After its history is condensed, a pet-grooming booking bot seems to have lost three settings made earlier in the chat: a note to offer morning slots first, a rescheduling tool added partway through, and a chosen effort level.

All three sat inside messages that were summarized by on-demand compaction on the Claude API (beta `compact-2026-09-04`). Once a request adopts the `compaction` block by putting it in place of those messages, these stop applying:

- text instructions in `role: "system"` messages;
- `tool_addition` and `tool_removal` blocks, unless the block has a `tool_changes` field;
- a per-message effort level.

Re-declare the instructions and tool changes in a `role: "system"` message directly after the adopting request's new `user` turn, and leave it there. Effort runs at the top-level `output_config.effort`, or at the model's default if that is unset, until a later message sets a level.